`claude-opus-4-6` sits at the low end of the current Claude Opus versions and `claude-opus-5-6` at the high end, with `claude-opus-4-7`, `claude-opus-4-8`, `claude-opus-5` and `claude-opus-5-5` between them. These six aliases select models whose context window is 1M tokens and whose max output is 128K tokens in every case. Replacing one alias with another in Claude API code therefore leaves those two limits as they were.